**No event for a change that clearly happened**

If the Security posture endpoint shows a result that none of your stored events account for, late delivery is only one possible cause. Occasionally no activity was ever written for that change, though this is rare. It is also possible for an attestation's date to fall before the first activity for its security control. Both situations arise because the Compliance API Activity Feed does not capture every Security posture change.